**Q: Doesn't the privacy-legal plugin's Privacy Currency Watch describe the FTC as reading the Health Breach Notification Rule narrowly?**

No, it describes the opposite. The Privacy Currency Watch in the privacy-legal plugin of Anthropic's claude-for-legal repository, last verified on 2026-05-10, notes under FTC enforcement trends that the FTC has taken an expansive reading of the Health Breach Notification Rule for health data. It names three settlements as showing that reading: GoodRx, BetterHelp and Premom. The file does not present the rule's reach as settled. Its entry ends with "Verify current scope," in line with the file's purpose of listing areas of privacy law most likely to have moved since model training.